**I saw `"role": "admin"` in a sample invite response. So I can use one enum for the request role and the response role, right?**

Keep them separate. On the `BetaOrganizationInvite` object, `role` is a `BetaOrganizationRole` with nine possible values: `admin`, `billing`, `claude_code_user`, `developer`, `managed`, `membership_admin`, `owner`, `primary_owner`, and `user`. The Claude API's Create Invite endpoint (`POST /v1/organizations/invites`, beta organization API) accepts only five as input: `billing`, `claude_code_user`, `developer`, `managed`, and `user`. Those five are further split by organization type, with `user`, `developer`, `billing`, and `claude_code_user` for Console and API organizations, and `user` and `managed` for Claude Enterprise. The `admin` value exists in the response type but cannot be assigned through the API.